`user.message`, and not `user.define_outcome`, is the event that should open a Claude Managed Agents (beta) scheduled run that files, escalates or closes tickets. The same holds for any cron-fired run whose work is changing records in outside systems. The reason is that such work leaves no artifact for the grader to score. A run that also yields a report, a dataset or a PR is a different case and keeps its outcome. An entry for `initial_events`:

```json
{"type": "user.message", "content": [{"type": "text", "text": "Escalate tickets that are overdue."}]}
```